**Q: ChatPlace is a startup, so I figure it went with Claude because it was the cheapest option. Correct?**

No. ChatPlace CEO Ilia Pankratov said the reverse in Anthropic's case study: "Claude models come at a premium, and we chose them anyway." His reasoning was that ChatPlace's entire product is text, namely carousels, DM responses and Reels scripts for Instagram creators, and he called the quality of that text the company's value proposition. When AI represents a creator to their paying customers, he said, poor quality doesn't just reduce results, it "destroys trust and kills retention."